**Plugin controls in Claude Code managed settings**

`strictKnownMarketplaces`, `disableSideloadFlags`, `syncClaudeAiPlugins` and `syncClaudeAiSkills` are the managed settings keys that restrict plugins in Claude Code. Plugins are an egress path, one of the routes that can carry session content off a machine. Claude Code's OpenTelemetry export records them with two events, `plugin_installed` and `plugin_loaded`. The `plugin_installed` event carries the attributes `plugin.name`, `marketplace.name` and `marketplace.is_official`, which identify the plugin and where it came from.